**`custom_instructions` in the beta-to-v1 upgrade**

`custom_instructions` is a beta input of the Claude Code GitHub Action that needs extra attention during an upgrade to `anthropics/claude-code-action@v1`. CLI options move into the `claude_args` input in v1, but no flag has the same name as `custom_instructions`. It becomes `--append-system-prompt` instead, written inside `claude_args` like any other Claude Code CLI argument.

```yaml
claude_args: '--append-system-prompt "Follow our coding standards"'
```